**Controlling work account use in Claude Mobile apps**

An organization on a Claude Team or Enterprise plan can keep its members from using their work account in Claude Mobile apps. The choice belongs to Owners, Primary Owners, and anyone in a custom role with Owner access. Enterprise organizations can also restrict by role, which Team plans can't do. The control for this is named Mobile app restriction.